An HR director's outside counsel pastes a long, rambling email into Claude and asks whether the non-compete it describes would hold up, without naming a state. Claude replies by asking which jurisdiction to use. That question comes from the first step of the `cocounsel-legal:deep-research` skill in the CoCounsel Legal plugin, which is framing the query for Westlaw Deep Research.

The step gives Claude three instructions. It extracts the legal research question from the user's query in clear, natural language. If the user names jurisdictions, it uses up to three of them. If the user mentions none, it asks which jurisdiction(s) to use. Had counsel written that the employee works in California and the company is in New York and asked about both, Claude could have moved straight to starting the research.